Given a request to the `/v1/vaults` API on Claude Platform on AWS, the HTTP method and path determine the AWS IAM action that must be allowed (namespace `aws-external-anthropic`):

| Request | Required action |
| --- | --- |
| `GET /v1/vaults` | `ListVaults` |
| `GET /v1/vaults/{id}` | `GetVault` |
| `POST /v1/vaults` | `CreateVault` |
| `POST /v1/vaults/{id}` | `UpdateVault` |
| `POST /v1/vaults/{id}/archive` | `ArchiveVault` |
| `DELETE /v1/vaults/{id}` | `DeleteVault` |

Archiving a vault and deleting a vault are separate permissions.